**I figured that if our bucket is unreachable, Anthropic just parks the Enterprise Frontier Safeguards data on its own storage until we're back. Is that how it works?**

There is no such fallback. In the Enterprise Frontier Safeguards beta, a failed write of Sealed Safety Data (prompts, responses, and model reasoning, encrypted in Anthropic's format) to your customer-owned bucket is retried, but only for a limited time. Anthropic doesn't redirect that data to Anthropic-managed storage, on either Amazon S3 or Google Cloud Storage. Data that hasn't reached your bucket is eventually deleted.

Because of that deletion, contact your Anthropic account team as soon as you notice a failure.